**Q: Can someone walk me through a really simple case? Say I've set up the text editor tool in the Claude API and I just want Claude to tell me what a file does.**

Take the prompt "Open the ./main.py file and summarize its contents". With the text editor tool available, Claude handles it in three steps:

1. It uses the text editor tool to view the file.
2. It reads the contents.
3. It gives you a summary.

The first step depends on your code. Only the tool's schema is built into Claude, so Claude asks to view ./main.py and the function that you wrote performs that operation. Nothing in the file is modified, since this request needs only a view.